**Copyright license in the Claude for Financial Advisors CLA: what rights, and to whom?**

Section 2 of the Individual Contributor License Agreement (CLA) v2.2 for Anthropic's Claude for Financial Advisors project covers this. Subject to the agreement's terms, the contributor grants a copyright license to Anthropic and to recipients of software distributed by Anthropic. The license is perpetual, worldwide, non-exclusive, no-charge, royalty-free, and irrevocable. It permits six activities: reproducing, preparing derivative works of, publicly displaying, publicly performing, sublicensing, and distributing. Those rights apply to the contributor's contributions and to such derivative works.